Notra's listing in the Claude Marketplace lays out a workflow in four stages. A team creates buyer personas, then tests the conversations those personas have with AI assistants. Next it sees who gets cited instead of its own brand. Finally it produces content and suggests backlinks, which the listing presents as the way to change the outcome.